Mounted files in a Claude Managed Agents (beta) sandbox are read-only copies. Mounting means attaching an uploaded file to a session through its `resources` so that it appears under `/mnt/session/uploads/`. The agent can read such a file, but it cannot modify the original that was uploaded. For example, an agent given `data.csv` can open `/mnt/session/uploads/data.csv` and analyze the rows without being able to alter the uploaded `data.csv`.